**Total beginner here. What actually happens when I type `ant auth login`, and where does the result end up?**

The command opens a browser-based OAuth flow against the Claude Console. You sign in there, and Anthropic's `ant` CLI receives credentials that let it call the Claude API from your machine.

```bash
ant auth login
```

The CLI stores those credentials under `$ANTHROPIC_CONFIG_DIR`, its configuration directory. The default location of that directory is specific to the operating system, so don't expect the same path on every computer. This interactive sign-in is meant for local development and scripting on your own machine. CI, servers and containers should use Workload Identity Federation.